**`user.tool_confirmation`: order of steps after approving a custom tool call**

`user.tool_confirmation` is the event that a Claude Managed Agents client sends to answer a custom tool call whose `evaluated_permission` is `ask`. After an approval the steps go in this order:

1. Send the `user.tool_confirmation`.
2. Run the tool in your application.
3. Send its `user.custom_tool_result`.

This sequence alone leaves a gap. An interrupt can close the call while someone is still approving it, and a client that does only these three steps runs the closed call anyway.